**Q: I'm writing a parser for `org_claude_code_managed_settings_mode_updated` records from the Claude Compliance API. Which fields give the old and new mode, and what values can they take?**

Read `previous_mode` and `current_mode`. This activity, returned by `GET /v1/compliance/activities`, records a switch in the serving mode of Claude Code managed settings, meaning whether the organization uses one organization-wide settings document or group-based profiles. `previous_mode` is the mode immediately before the change, and `current_mode` is the mode immediately after it.

Both fields take one of three strings: `"group_based"`, `"org_level"` or `"unspecified"`. Handle all three in your parser. A move to group-based profiles looks like this, with other fields omitted:

```json
{
  "type": "org_claude_code_managed_settings_mode_updated",
  "previous_mode": "org_level",
  "current_mode": "group_based"
}
```